During a renewal call, a customer of a research-assistant platform built on the Claude API asks whether the vendor can pass along Anthropic's enterprise safeguards offering. The account manager brings the question to the platform's developers, who aren't sure a customer can get it through an intermediary.

The offering is Enterprise Frontier Safeguards (EFS), and a company can offer it to its end customers, the customers who use Claude through its product or platform. Doing so involves the company accepting the EFS terms, so the team puts that acceptance on its plan. Offering EFS is one of the paths connected to user profiles, the Claude API feature that lets Anthropic tell each end customer's traffic apart by an ID sent on every request made for them. The guidance to follow is titled "Offer Enterprise Frontier Safeguards to your customers."